**Reading the "Invalid `signature` in `thinking` block" message**

This Claude Fable 5.2 error reports a failed prefix check, meaning that thinking blocks were sent back after an edit to `system`, `tools` or earlier messages:

```text
messages.5.content.0: Invalid `signature` in `thinking` block. The block is bound to a different conversation.
```

It arrives with status 400 and returns again if the identical body is resent. The rest of the message names two remedies. One is removing the block. The other is setting `thinking.block_binding.prefix_mismatch_behavior` to `"drop_block"`, which requires `thinking-binding-controls-2026-08-01` in the `anthropic-beta` header.